To get a Google-signed identity token addressed to `https://api.anthropic.com` from Python code on Google Cloud, two Google modules are enough: `google.auth.transport.requests` supplies the `Request` object and `google.oauth2.id_token` does the fetching. Wrapping them in a function with no arguments produces a token provider that the Anthropic Python SDK can call for Workload Identity Federation with the Claude API. The example names it `fetch_google_identity_token`:

```python
import google.auth.transport.requests
import google.oauth2.id_token

AUDIENCE = "https://api.anthropic.com"

def fetch_google_identity_token() -> str:
    request = google.auth.transport.requests.Request()
    return google.oauth2.id_token.fetch_id_token(request, AUDIENCE)
```